The new head of engineering at a datasheet-lookup company for electronics makers finds, in a predecessor's notes, a record of accepting Anthropic terms about not retaining data. Her checklist still lists another acceptance, and she is tempted to click through just to be safe.

Clicking is not the safe default here. A platform that accepted zero data retention (ZDR) terms earlier might not need the **Platform Zero Data Retention terms** at all. The same holds for a platform that has only non-promptable offerings. In either case, the step on Claude Platform is to ask the Anthropic account team before continuing in the Verification Portal. Accepting has real effects: done too early, it can give ZDR to end customers who aren't eligible. She should tell the account team about the earlier acceptance and the company's offerings, then wait for its answer.